HTTP 200 with `"status": "approved"` and `"type": "spend_limit_increase_request"` tells a Claude API client that a member's pending request for a higher spend limit went through. The same body also has `id`, `actor`, `created_at`, `period`, `resolution`, `resolved_at`, `resolved_by`, `spend_limit` and `spend_summary` at its top level, eleven fields in all. This is the success response of the beta Approve Spend Limit Increase Request endpoint, `POST /v1/organizations/spend_limit_increase_requests/{spend_limit_increase_request_id}/approve`.